**Q: I'm new to security. If Zero Trust was formalized back in 1994, what made the industry actually start taking it seriously?**

Breaches did. Anthropic's guide on Zero Trust for AI agents says the idea gained real momentum after high-profile breaches exposed the limits of perimeter-based security, the approach that Zero Trust replaces. Those incidents pushed the industry to rethink its foundational assumptions. The guide traces the concept to Stephen Paul Marsh's 1994 doctoral thesis but credits the later breaches with driving the shift, which in turn produced concrete guidance from NIST and the National Security Agency.